Moving back and forth between a terminal and a browser to handle code review feedback is the problem that one claude.com marketplace plugin says it removes. Its listing claims to do so by letting the developer read and resolve automated pull request review comments without leaving Claude Code. Those comments come from Greptile, an AI-powered review agent integrated with GitHub and GitLab, and the tool is the Greptile plugin.